A request like "we want to use AI for [vague thing]" has to be made specific enough to classify accurately. Five questions do that. They cover the AI's function (content generation, decisions, recommendations or task automation), whom or what it acts on (employees, customers, third parties or only internal data), whether a person reviews output before anything happens, the proposed vendor or tool, and whether use stays internal or reaches customers or other outside parties. Asking them is Step 1 of use-case-triage, a skill in the ai-governance-legal plugin of Anthropic's claude-for-legal repository.